**When I compare language models, should I care how each one tokenizes? What can that choice even affect?**

It can affect three things: the model's performance, its vocabulary size, and its ability to handle out-of-vocabulary words. Tokenization is the method by which text is encoded into tokens, the smallest units a language model processes. It involves a trade-off, since larger tokens improve data efficiency while smaller ones let a model cope with uncommon or never-before-seen words. Methods can differ even within one model family. Claude 4.7 and later models and Claude Mythos Preview use a newer tokenizer that produces approximately 30 percent more tokens for the same text than earlier Claude models.